A file and an instruction about that file travel together as a single user turn when Java code calls the Claude API. Take a research paper plus the prompt "Summarize this". Each part becomes one content block, meaning one item in the message's list, and each has its own wrapping method.

```java
DocumentBlockParam doc = DocumentBlockParam.builder()
    .source(UrlPdfSource.builder().url("https://...").build())
    .build();
```

```java
.addUserMessageOfContentBlockParams(List.of(
    ContentBlockParam.ofDocument(doc),
    ContentBlockParam.ofText(TextBlockParam.builder().text("Summarize this").build())))
```

The paper is wrapped by `ofDocument` and the prompt by `ofText`. The Claude Java SDK method that accepts the list as one user message is `.addUserMessageOfContentBlockParams(...)`.